# Two lists named `allowFrom`: a comparison for the Claude Code Discord plugin

The name `allowFrom` appears at two levels of `~/.claude/channels/discord/access.json`, the file where the Discord plugin for Claude Code (anthropics/claude-plugins-official) keeps its access configuration. Both lists deal with senders, identified by snowflakes (Discord's permanent numeric user IDs), but they guard different places.

| | Top-level `allowFrom` | Per-channel `allowFrom` |
| --- | --- | --- |
| Location | Root of the file | Inside a channel's entry under `groups` |
| Purpose | Users allowed to DM the bot | Senders allowed to trigger the bot in that channel |
| Companion key | `dmPolicy` | `requireMention` |
| When empty | Every DM sender falls under `dmPolicy` | Any member can trigger the bot |

```json
{
  "dmPolicy": "pairing",
  "allowFrom": ["184695080709324800"],
  "groups": {
    "846209781206941736": {
      "requireMention": true,
      "allowFrom": []
    }
  }
}
```

At the root, the array holds user snowflakes as strings. A direct message from anyone missing from it is handled according to `dmPolicy`; under `"pairing"`, that sender receives a pairing code and the message is dropped.

Inside a channel entry, the list is a restriction that starts to bite only once it has entries. An empty one opens the channel to all members, yet it does not override `requireMention`: while that flag is `true`, the bot still answers only @mentions and replies.

Emptiness thus points in opposite directions. An empty root list means nobody is yet approved for DMs, whereas an empty channel list means nobody is excluded. The first case is also what happens when the file is absent altogether, since the plugin then assumes `pairing` with empty lists and the first DM sets off pairing.